A reference in one of Claude's cited answers can be as narrow as one sentence or as wide as a paragraph and beyond. Both sizes come from the same building blocks: when a document is split by sentence, a sentence is the smallest citable unit, and longer spans are formed by joining consecutive sentences. The processing step that fixes this lower limit is called chunking, and the Claude API performs it as part of the citations feature.